Priya teaches physics at a secondary school and prepares her lessons with Claude. She wants the numbers in her worked examples to come from a dedicated calculation engine, so she browses the Claude Marketplace at claude.com/marketplace for something that adds computation.

There she finds the Wolfram listing, which carries the tagline "Inject precise, real-time computation and knowledge". The product it offers is the Wolfram MCP Server, which integrates Wolfram Language and Wolfram|Alpha and provides access to curated data and sophisticated algorithms. That matches her goal, because the listing describes queries being converted into Wolfram Language for precise evaluation.

To get it, Priya opens the page at claude.com/marketplace/plugins/wolfram and selects "Add to Claude", a link that opens in a new tab.